**Does the model need a skill's YAML frontmatter at activation?**

A developer adding Agent Skills support has to decide whether the YAML frontmatter of `SKILL.md`, the file that defines a skill, goes to the model along with the instructions when the skill is activated. Either decision works in practice. Keeping the frontmatter means the model sees the whole file, which is the full-file approach. Parsing it out and returning only the markdown instructions is the body-only approach, also described as frontmatter stripped.